Which 2–3 rules will a teacher hold themselves to when using AI, and which single kind of work will they always do on their own? An educator checks that both answers appear when asking AI to draft the personal AI value document, the Lesson 8 exercise in AI Fluency for K-12 Educators on Claude Academy.